"Schedule instead of webhooks" is an extension listed in the CLAUDE.md of the Sentry autofix quickstart (anthropics/claude-quickstarts). By default the quickstart's server starts a Managed Agents session when Sentry posts a signed `issue` / `created` webhook. The alternative is a scheduled deployment that runs `search_issues` each hour to look for new unresolved issues. For details, the file points to the scheduled deployments topic in `/claude-api`, the command that loads the Managed Agents API reference.